**Claude Desktop's `server` helper: quit Desktop before removing it**

`server` is the helper program that Claude Desktop installs, along with Claude Code, on a Linux or macOS remote machine used for SSH sessions. Removing the two programs for one user begins on the user's own computers: quit Claude Desktop on each computer that the user connects from. Skipping this step can undo the removal, because Desktop is able to reconnect on its own, and it installs both Claude Code and the helper again the next time it connects.